Lowering the thinking budget to its 1,024-token minimum won't guarantee that a Claude Haiku 4.5 request stops thinking at 1,024 tokens. Under extended thinking (deprecated on Claude Platform), nothing enforces `budget_tokens` at the point where it runs out, and use may land below or above the number that was set. The firm cap comes from another request field, `max_tokens`, which is the hard limit.